**Why do my one-line requests to Claude Code give so-so results?**

*A coworker gets much better output than I do, and her prompts look like little specs. Is that really necessary?*

Her approach matches how Claude Code works best, which is as an effort multiplier: the more context and structure you provide, the better the results you get back. A one-line request gives Claude little to multiply. Context means things like having Claude read the files relevant to your feature so it sees your coding patterns. Structure means things like asking for a plan first, or listing numbered requirements, before asking for the implementation. Try adding both to your next request instead of sending a single sentence.